A reviewer reading through a workshop's agent instructions wonders why the agent is told to write a program when it could simply read the stock data a page at a time. The file is the `weekly-report` skill of StockPilot, the inventory-management exercise in Anthropic's anthropics/cwc-workshops repository, and it states its reason under the heading "Do this in code".

The reason is size: "The CSVs are large (stock_levels is ~67k rows)." The skill therefore has Claude write a single Python script, run through code execution, that loads the files once, computes everything and prints the report as markdown. It also says not to page through the data with tool calls, and calls that approach "exactly the pattern this skill replaces."